Semantic search, keyword search, relationship lookups and record keeping usually end up in separate databases, and every boundary between them has a cost: one more integration to build, one more credential to manage, and one more spot where what the agent sees can drift. Collapsing all four jobs into one MongoDB Atlas cluster, queried in one language over one `pymongo` connection, removes those boundaries. The Claude Cookbook's fraud-review recipe for Claude Managed Agents takes this single-engine approach.